**The Anthropic Terraform provider examples want an organization ID and I don't know mine. I think the `ant` command can show it?**

That's right: running `ant auth status` shows the organization ID. Copy that value into the `TF_VAR_organization_id` environment variable, which is how the examples in `anthropics/terraform-provider-anthropic` receive it:

```bash
ant auth status
export TF_VAR_organization_id="<organization ID>"
```

After exporting the variable, run `terraform init` and `terraform apply` from the example's directory. You can skip the lookup for the `bedrock` example, which takes `aws_account_id`, `aws_region`, and `agent_role_arn` in place of `organization_id`.